A Console Admin API key can read the Compliance API Activity Feed, the record of organization-wide activity events in a Claude Console organization, only if the Compliance API was enabled before the key was created. A key that predates enablement can't read the feed. The fix is to replace it with a new key.